**`<APP_ID>` and `AZURE_CLIENT_ID`**

`<APP_ID>` and `AZURE_CLIENT_ID` are two different client IDs used when an Azure Kubernetes Service (AKS) pod federates to the Claude API with Entra Workload Identity. `<APP_ID>` belongs to the app registration that represents the Claude API audience, and the scope `api://<APP_ID>/.default` asks Microsoft Entra for a token addressed to it. `AZURE_CLIENT_ID`, injected into the pod by the workload identity webhook, belongs to the managed identity and identifies the caller. Neither can replace the other.

```python
"client_id": os.environ["AZURE_CLIENT_ID"],
"scope": "api://<APP_ID>/.default",
```